An IT technician at a design agency has a ticket to prepare a workstation so that a developer can connect a private server to Claude. She needs a checklist of software, permissions and firewall rules.

Anthropic's mcp-tunnels plugin lists four requirements:

- Docker and Docker Compose
- OpenSSL 1.1.1 or newer
- a Claude Console role that can manage MCP tunnels
- outbound access to `api.anthropic.com:443` and to the tunnel edge on port 7844, TCP and UDP

The Console role matters because the developer creates the tunnel and registers the CA certificate in the Console. OpenSSL generates the certificates, and Docker Compose runs the container stack. On the firewall, every rule she adds is outbound, because traffic flows over an outbound-only connection and no inbound ports are opened.